`dream_id` is the single path parameter of the Claude API's Cancel a Dream endpoint, `POST /v1/dreams/{dream_id}/cancel`. It is a string holding the ID of the dream to cancel, written in the form `drm_...`. A dream, in the research-preview Dreams API, is an asynchronous job that produces a reorganized version of a memory store from that store and past sessions.